**My 2560x1600 screenshot is under 2,576 px wide. Why would it still be too large?**

Two limits apply, and the long edge is only one of them. Claude Opus 4.7 and later models, a group that includes every model supporting the computer use toolset `computer_toolset_20260801`, take images up to 2,576 pixels on the long edge and up to 4,784 visual tokens in total. Visual tokens are counted as `⌈width / 28⌉ × ⌈height / 28⌉`, and the cap corresponds to approximately 3.75 megapixels.

A 2560x1600 image works out to 92 × 58 = 5,336 tokens, which is over. By comparison, 1920x1080 is 69 × 39 = 2,691. On these high-resolution-tier models, make your resize logic target the visual-token count instead of a total pixel count.